Two dated values recur whenever the example curl commands run a deployment through the Claude API's beta Run Deployment Now endpoint (`POST /v1/deployments/{deployment_id}/run`). The value `2026-10-21` is sent in the `anthropic-version` header, and `managed-agents-2026-04-01` is sent in the `anthropic-beta` header. The dates differ, so they should not be swapped:

```bash
-H 'anthropic-beta: managed-agents-2026-04-01'
-H 'anthropic-version: 2026-10-21'
```